# Shell command safety in Claude Code 2.1.347

Claude Code runs shell commands through its Bash tool, and several separate controls decide whether a command goes ahead. Version 2.1.347 (December 14, 2026) added or tightened four of them.

**A refusal for destructive deletes.** The release added a check on macOS, Linux and WSL that refuses to `rm` your home folder, the whole disk or a top-level system folder. It applies even when the `rm` is inside a script. The check does not apply on self-hosted runners or with a temporary config folder.

**Narrower allow rules.** An allow rule lets a matching command run without asking. In a breaking change, rules such as `Bash(rm *)` and `Bash(sed *)` stopped covering those commands when `xargs` runs them. An interactive session asks instead, and `claude -p` refuses the command.

**Read-only commands in automation.** A second breaking change affected Agent SDK apps and Claude Code GitHub Actions. There, a read-only Bash command that contains shell syntax, such as `$` or brackets, began to need the app's permission or a `Bash` allow rule.

**A way past an auto mode block.** Auto mode can block an action that Claude attempts. The release added a prompt to allow the blocked action, shown when Claude stops without having done it. For a command in the terminal, two key sequences answer it:

| Keys | Effect |
|---|---|
| `ctrl+x y` | Always allow the command |
| `ctrl+x o` | Allow it once |